**Blue or orange on a VS Code tab**

A permission still waiting for an answer and a completion not yet read are two states worth noticing from the tab bar. In VS Code, Claude Code signaled the first with blue and the second with orange. These markers, called tab icon badges, arrived with version 2.0.73 of Claude Code, dated December 19, 2025.